**Compliance audit preparation in Claude Cowork: an overview**

Before a compliance audit such as SOC 2, an organization's paperwork is often spread across files with unhelpful names. Claude Cowork, used through the Claude desktop app, handles this kind of job. It takes a folder of policy documents, contracts, and records and turns it into an organized, clearly named collection that is ready for regulatory review.

The work depends on local file access. In Claude Desktop, Claude works directly with files on the user's computer, and when pointed at a folder it can read everything inside, including PDFs, Word docs, spreadsheets, and scans. A mixed folder of policies, procedures, contracts, evidence, and scans is processed all at once.

Claude identifies each document by reading it. A file called `scan0042.pdf` or `policy_v2_final.docx` says little through its name, but its contents show what it is. For that reason the user does not have to rename or sort anything before handing the folder over.

What the user does have to supply is the standard to sort against. The prompt needs the audit scope or the control framework, meaning the set of control categories (Access Control, Change Management, Incident Response, and so on) that the documents should be grouped under. A SOC 2 prompt might state that the scope covers security, availability, and confidentiality. With that information, Claude categorizes every document, renames the files to match, and flags places where documentation is missing, while the user moves on to other work.